**Q: Our org admins set a cap on how long API keys can live. I assume that means I can't pick "Never" when I create a key in the Claude Console anymore?**

That's right. When an organization has a maximum expiration policy for API keys, the Never option is unavailable in the Claude Console. The policy also constrains the other two ways of setting an expiration: both the presets and custom durations are limited to the policy maximum, so typing in a custom duration won't get you a longer-lived key. The full set of choices in the Console is a preset (3 hours, 1 day, 7 days, or 30 days), a custom duration, or Never, and the policy trims that set.